Marcus has no deals to run. He prepares directors' meetings at a regional insurer, records them and tracks yearly approvals, and he wonders what setup will ask of someone in his seat.

He would select the Board & Secretary module, Part 2B of the cold-start-interview skill in the corporate-legal plugin (Anthropic's claude-for-legal repository). If active, it takes about 3–4 minutes and writes to `## Board & Secretary` in the config.

The questions cover his formal role, board size and composition, committees, the board materials tool (such as Boardvantage, Diligent or BoardEffect), and the meeting schedule. They continue with minutes practice, the use of written consents in lieu of meetings and any limits on them, and the annual governance cycle: director elections, auditor ratification, equity plan approvals, say-on-pay if public, and board self-assessment.